**We're turning on Enterprise Frontier Safeguards. I assume Anthropic's reviewers keep looking at flagged cases like before?**

That assumption doesn't hold. Under Enterprise Frontier Safeguards (EFS), a beta offering from Anthropic, Anthropic Human Review is always off. Reviewing Safety Cases becomes the job of your own team, so decide who will do it before you move a workspace over. The Claude Console reflects the handover: once Human Review is off, the workspace's side panel on the Workspaces page shows **Case review by** as **My organization**. If you send Safety Cases to a Cloud Storage bucket in your own Google Cloud account, your reviewers also need access to those files, which you grant yourself in Google Cloud IAM.